Since his promotion to regional director, Rafael writes differently, and the style profile he built in Claude Cowork sounds like his old job. He fears that refreshing it would wipe his hand-added rules.

A scheduled task keeps /my-voice, the skill holding that profile, current as his role shifts. He asks Claude to schedule the refresh or opens Scheduled in the sidebar. The task re-reads the last 90 days of sent mail and Slack and merges anything new into the skill, preserving rules added by hand. A monthly refresh is the suggested habit, while this example prompt runs weekly:

```
Set up a scheduled task for every Sunday at 6pm: re-read my sent mail and Slack from the last 90 days, update the /my-voice profile with anything new, and keep every rule I've added manually intact.
```